A marketing copy tool has spent twenty turns learning about a client's brand, and the user now wants to explore a playful direction and a formal direction side by side. The SDK helper for message threads, a Claude API beta (header `message-threads-2026-08-12`) that keeps a conversation on the server, can branch the work with `thread.fork()`. C# and Go use `thread.Fork()`, PHP uses `$thread->fork()`, and Ruby uses `thread.fork`.

A fork copies the conversation, the fields and the request options, and making it sends nothing to the API. The fork's first turn sends the full conversation in a new create request, the kind of request that starts a thread on the server. From then on the two threads are independent, so the playful drafts never show up in the formal branch.